Version 2.13.4 is the lowest release of its JSON library that the Anthropic Java SDK is compatible with, while 2.19.4 is the one it depends on by default. A project on an older release can still run into bugs in that library, since the SDK doesn't work around every one and expects an upgrade instead. The library in question, which handles the SDK's JSON serialization and deserialization, is Jackson.